Turning a goal, an audience, a timeline and a budget range into a full campaign brief is one of the example workflows in the README of Anthropic's Marketing plugin. The output sets out objectives, segments the audience, states key messages, lays out a channel strategy, schedules content week by week and lists KPIs to track as success metrics. The slash command that does this is `/campaign-plan`.